Existing consent and survival after a plugin uninstall are the two reasons skills in Anthropic's small-business plugin should use the owner's account-level connector entry when it and the plugin's copy are both authorized. Otherwise they call the entry that is authorized, and calling both is ruled out. Nor should a skill ask which entry is the source of record, a question meant for two vendors such as two ledgers. All of this follows from `shared/connector-neutrality.md`, which counts `<name>` and `small-business:<name>` as a single connector.